An indie developer with startup credits at several cloud vendors is choosing where to host a craft brewery's batch planning agent. The agent must reconsider its schedule after each fermentation reading, so the host has to support that.

The feature is interleaved thinking, in which a Claude model such as Claude Opus 5.6 reasons between tool calls. It is stable on all of these platforms:

* Claude API
* Amazon Bedrock
* Amazon Bedrock (bedrock-runtime)
* Claude Platform on AWS
* Claude Models on Google Cloud (Anthropic managed)
* Claude Models on Google Cloud (Google managed)
* Microsoft Foundry

One condition follows the developer to each of them. Claude Opus 4.5 and Claude Haiku 4.5 interleave only with extended thinking, which is deprecated, plus the beta that uses the header `interleaved-thinking-2025-05-14`.